**Upgrading doesn't invalidate a leaked secret**

Any secret that an earlier release of self-hosted Claude Managed Agents exposed keeps working until it is replaced. One place to look is the server log, where a string of the form `sk-ant-oat01-...` is an environment key. A key can end up there if someone supplied it where `cma-server-admin` expected an ID. You don't have to wait for the upgrade: search the logs now and replace every key that turns up.